After a blocked connector is delisted from the claude.ai connector directory, its Connector Request Block may still show a label. The last display name the directory gave it stays in `directory_connector.name`, though that can be null. The one-line summary in `description` and the directory page link in `directory_url` both become null, as they also are for a listing with no description or no page yet. These fields come from the beta Connectors API, which only Claude Enterprise organizations can use.